A contractor bidding on a security app for the CrowdStrike Falcon platform worried that an AI coding aid would help with the first day's setup and then leave him alone for release and testing. He also wanted working examples to compare against.

The CrowdStrike Falcon Foundry plugin for Claude is organized to last through the whole project. It contains ten specialized skills, and together they cover the full app lifecycle, starting at scaffolding and continuing through deployment and end-to-end testing. Every one of the ten includes reference implementations drawn from CrowdStrike's open-source sample apps, which answers his wish for examples. He describes the app in a prompt, and Claude delegates the implementation of each capability to the appropriate skill.